**I assume MSApps Agents MD Optimizer just flags files that are too long. Does it look at the content at all?**

It looks at content too. The plugin's Claude marketplace listing says that it detects anti-patterns in agent-instruction files such as CLAUDE.md and AGENTS.md, and it names four: embedded API docs, negative rules, tutorials, and preemptive file preloads. The listing introduces these with the word "like", so they are examples and not necessarily the complete set. An AGENTS.md that has API documentation pasted into it, or one that contains a tutorial, shows the kind of pattern that MSApps Agents MD Optimizer is described as catching when it audits a file.